Creating `anthropic_beta_external_storage` with the Anthropic Terraform provider also activates the storage, and Anthropic checks the organization's bucket at that point. Should one of the checks fail, the Terraform apply fails and shows which checks failed. The next apply then replaces the storage. External Storage here means a bucket in the organization's own cloud account that receives inference data.